# Reference card: web search by product and by platform

Two questions determine how Claude's web search tool, which retrieves current web content, can be used: which API carries the work, and which platform hosts it.

## By product

| | Messages API | Managed Agents |
| --- | --- | --- |
| How it turns on | Add a `web_search` tool to `tools` | On by default once the agent toolset is added |
| Domain lists and `user_location` | Set on the tool | Set on the toolset's `web_search` entry |
| `max_uses` | Set on the tool | Not available |

Managed Agents also lacks the `citations` and `cache_control` settings for web search. A design that depends on capping searches with `max_uses` therefore belongs on the Messages API.

## By platform

**Both products, all models.** The Claude API, Claude Platform on AWS, and Claude Models on Google Cloud (Anthropic managed) provide web search in the Messages API and in Managed Agents.

**Messages API, all models.** Microsoft Foundry (hosted on Anthropic) provides web search through the Messages API.

**Messages API, all models, basic version only.** Claude Models on Google Cloud (Google managed) and Microsoft Foundry (hosted on Azure) provide `web_search_20250305` alone. They do not provide dynamic filtering, the feature of `web_search_20260209` and later versions that lets Claude filter results with code before they enter the context window.

## Two cases

A team on Claude Platform on AWS wants an agent that searches only a list of standards websites. Managed Agents fits: the team adds the agent toolset and places the domain list on its `web_search` entry.

Another team runs Claude on Google Cloud (Google managed). It calls the Messages API and uses `web_search_20250305`.